**Shouldn't a decision log only list settled things? I was going to drop the part about unresolved points from my Claude Cowork prompt.**

Keep it in. Asking Claude for what is "still open or contested" stops the log entry from papering over disagreement, and it shows the team exactly what still needs a call. A thread can settle one question while leaving another in dispute, and an entry listing only the settled part would make the matter look finished. The suggested Claude Cowork prompt for a decision log therefore asks for open questions as their own part of the entry, alongside the decision, the owners and links to the original messages.